**Seats and usage in the standalone Claude Science desktop app**

The standalone Claude Science desktop app, which has since closed, ran on the same seat as the rest of claude.ai. Its usage was counted in the same way as usage of Claude Code and Cowork. These rules describe the former desktop app; Claude Science has since moved into Claude, where it can be turned on.